Support for API version 2026-10-21 reached TypeScript developers on Amazon Bedrock as a breaking change. Anyone upgrading from 0.36.0 or an older release of Anthropic's Bedrock package should expect that break when reaching the release that introduced it: `@anthropic-ai/bedrock-sdk` version 1.0.0, dated 2026-10-21, one day after 0.36.0.